`manager-report` is the skill for managers in the Common Room plugin for Claude. It gives a team snapshot with team totals and per-rep activity counts, 1:1 prep with coaching flags, a view of which plays the team worked, and trends. The plugin's README states that the skill never scores or ranks reps. Any list in the report can become a segment.